`tool_search_tool_search_result` is the `content` type that holds the matches when the Claude API streams a tool search tool call. It arrives in the `content_block_start` event of a new block, separate from the one for the search call:

```sse
event: content_block_start
data: {"type": "content_block_start", "index": 2, "content_block": {"type": "tool_search_tool_result", "tool_use_id": "srvtoolu_xyz789", "content": {"type": "tool_search_tool_search_result", "tool_references": [{"type": "tool_reference", "tool_name": "get_weather"}]}}}
```

The block's `tool_use_id` is the `srvtoolu_...` ID of the search, and each `tool_reference` names one tool through `tool_name`. Claude then carries on with the discovered tools.